**Q: Total beginner here. What's the overall process for moving what my old chatbot remembers into Claude?**

Claude's memory import has three steps:

1. Export your memory from your current AI service by running an export prompt in a chat there. Claude's import flow displays a recommended one.
2. Open the built-in import flow in Claude. In the new memory experience, go to Settings > Your Claude (Settings > Memory in the older layout) and select "Import."
3. Paste the exported text into the text box and click "Add to memory."

Import works on the web and Claude Desktop for Free, Pro, Max, Ultra, Team, and Enterprise plans, except Enterprise organizations on the legacy memory experience. It's experimental, so some memories may not be incorporated.